The `multiagent` argument of the Python SDK's `client.beta.agents.create` gives a Claude Managed Agents (beta) agent dynamic workflows, programs that run many agents in phases. The `system` prompt says when to start a run. Python needs SDK 1.13.0 or later, and Amazon Bedrock doesn't accept this type.

```python
agent = client.beta.agents.create(
    name="Contract Reviewer",
    model="claude-opus-5-6",
    system="You review contracts. When you're asked to review more than a few contracts, start a workflow run that reads them in parallel and combines the findings. Review one or two contracts yourself, without a run.",
    tools=[{"type": "agent_toolset_20260401",
            "default_config": {"permission_policy": {"type": "auto"}},
            "configs": [{"name": n, "enabled": False} for n in ("web_fetch", "web_search")]}],
    multiagent={"type": "multiagent_20261001", "workflows": {"type": "enabled"}},
)
```